Displaying an image received in Zoom Video SDK for Web chat, or creating a download link for it, calls for the file as a blob that `URL.createObjectURL` can turn into a URL. The blob is obtained by passing `true` after the message ID and file URL in `chatClient.downloadFile`. Leaving out that third argument makes `downloadFile` download the file and return a cancel function instead.

```javascript
try {
  const blob = await chatClient.downloadFile(messageId, fileUrl, true);
  const url = URL.createObjectURL(blob);
} catch (error) {
  console.error('Download failed:', error);
}
```